A mobile developer notices that he gives Claude Code the same instructions in conversation after conversation. He would prefer that those repeated instructions became automatic rules, and he does not want to build them from scratch.

The official Claude Code plugin hookify is meant for automation rules. It creates hooks from conversation patterns. Hooks are automatic actions in Claude Code; the claude-code-setup plugin's README gives auto-format, auto-lint and blocking sensitive files as examples.

The claude-automation-recommender skill, part of claude-code-setup in anthropics/claude-plugins-official, lists hookify under Git & Workflow in its plugins reference. Its quick reference recommends hookify when a user wants automation rules, which is his case. He can install it and view its details with these commands:

```bash
/plugin install hookify
/plugin info hookify
```